Joining a session is not the first thing a Zoom Video SDK app on macOS does. The SDK is initialized beforehand, together with its delegate/event bridge, meaning that delegates are attached by the time the app joins. When the join does happen, it is made with a user identity. This ordering comes from the macOS Lifecycle Workflow page in the video-sdk skill of the Zoom plugin, a partner-built plugin for Claude.